Procurement at a car-rental company keeps a register of every service that staff depend on, with columns for release status and governing contract. A developer has to fill in the row for the extra protections that the company's fleet-support vendor, whose tool runs on Claude, asked it to request from Anthropic.

The row is for Enterprise Frontier Safeguards (EFS), one of the things a company can apply for from a vendor's link in Anthropic's Verification Portal. Its release status is beta.

For the contract column, EFS is available under the customer's agreement with Anthropic. That includes documents such as the Internal use only terms, the Commercial Terms of Service (https://www.anthropic.com/legal/commercial-terms), and the Service Specific Terms (https://www.anthropic.com/legal/service-specific-terms). The developer can enter "beta" and pass those three names to whoever reviews the company's agreements.